**Q: Claude Code is warning me that one of my files can't be read properly until it's saved as UTF-8. I'm fairly new to this and the file looks totally normal when I open it. Do I need to rewrite it?**

A rewrite isn't needed. The warning text is `can’t be read properly until it’s saved as UTF-8`, and it is about the file's encoding, which is the way the characters are stored on disk. UTF-8 is the encoding Claude Code is asking for.

The whole fix is to save the file that Claude Code warned about as UTF-8. Until you do, Claude Code can't read that file properly.